An administrator updates his company's centrally hosted Claude Code configuration on Monday morning. He wants to be sure nobody begins working until their machine has the newest copy, and until now he has posted a chat message asking people to wait. The centrally hosted configuration is called server-managed settings, and the key `forceRemoteSettingsRefresh` blocks startup until those settings are freshly fetched.

Two conditions apply. The block holds in sessions that fetch server-managed settings, so it isn't a gate on sessions that don't fetch them. The key is also managed-only: it goes in the settings the organization deploys, never in `~/.claude/settings.json`, `.claude/settings.json`, or `.claude/settings.local.json`. He adds `forceRemoteSettingsRefresh` to the managed settings and retires the chat message.